A developer who authenticates with `gcloud` can remove a memory from a memory store by passing the printed access token in the `Authorization` header. The project and workspace go into the URL path through `ANTHROPIC_GOOGLE_CLOUD_PROJECT` and `ANTHROPIC_GOOGLE_CLOUD_WORKSPACE_ID`, ahead of the store ID and memory ID. The result is the curl form of the Claude API's beta Delete a Memory request on Google Cloud (Anthropic managed):

```bash
curl https://claude.googleapis.com/v1/projects/$ANTHROPIC_GOOGLE_CLOUD_PROJECT/locations/global/workspaces/$ANTHROPIC_GOOGLE_CLOUD_WORKSPACE_ID/invoke/v1/memory_stores/$MEMORY_STORE_ID/memories/$MEMORY_ID \
    -X DELETE \
    -H 'anthropic-version: 2026-10-21' \
    -H 'anthropic-beta: agent-memory-2026-07-22' \
    -H "Authorization: Bearer $(gcloud auth application-default print-access-token)"
```